**Q: We run our Zoom RTMS bot behind a proxy and keep getting "Keep-alive timeout". Could the proxy really be responsible?**

It could. The Zoom plugin's RTMS Bot guide, part of Anthropic's knowledge-work-plugins repository, lists this among its checks: make sure that a firewall or proxy is not blocking WebSocket pings. RTMS (Real-Time Media Streams) bots receive meeting media over WebSockets and send keep-alive pings on the media connection.

Also verify that your ping/pong implementation is correct, which the guide gives as a separate step for the same error. Its remaining advice concerns two settings: increase `keepalive_timeout_ms` for network congestion, and increase `keepalive_interval_ms` when the server is overloaded.